The frozen input set is what all arms share in the A/B/C experiment that validates a preserved-thinking migration on the Claude API. Preserved thinking, available on models such as Claude Fable 5.2 and Claude Mythos 5.1, keeps earlier reasoning valid only while the conversation before it is unchanged. The experiment has three arms: today's harness, today's harness with `drop_block` (invalidated reasoning is dropped), and the fixed harness with `drop_block`. One set of inputs is fixed for the whole experiment, and every arm uses exactly that set.